**`the merge never settles` and `refused to the engine`**

Two Claude Code debug log lines report that values from a mod's `settings.read` hook didn't apply. `settings.read: the merge never settles for <key>` says that the keys named in the line keep the values from the settings sources, and the step to take is setting them in a settings file. `settings.read: refused to the engine` says that Claude Code's own request for settings was refused, so your value wasn't used. There, the next step is finding what refused the request.